**`client.beta.sessions.threads.events.stream` (Python)**

`client.beta.sessions.threads.events.stream` opens the event stream of one Claude Managed Agents child thread. With `event_deltas=["agent.message"]`, it delivers `event_delta` events whose preview text sits in `ev.delta.content.text`. A watcher should exit on `session.thread_status_idle`, emitted when the child's turn finishes, or on `session.thread_status_terminated`. The call needs `anthropic>=0.118.0` and the `managed-agents-2026-04-01` beta header. Previews are best-effort; the buffered `agent.message` holds the complete text.

```python
BETAS = ["managed-agents-2026-04-01"]
with client.beta.sessions.threads.events.stream(
    thread_id,
    session_id=session.id,
    event_deltas=["agent.message"],
    betas=BETAS,
) as thread_stream:
    for ev in thread_stream:
        if ev.type == "event_delta":
            print(ev.delta.content.text, end="", flush=True)
        elif ev.type in ("session.thread_status_idle", "session.thread_status_terminated"):
            break
```